**Q: A trial shows no results on ClinicalTrials.gov. I assume asset-comps takes that as proof that the results aren't public?**

It doesn't. The asset-comps skill, in Anthropic's anthropics/life-sciences repository, notes that ClinicalTrials.gov often has no results posted for a trial even when a paper or abstract exists. Its Research phase therefore tells Claude to search PubMed, conference abstracts and sponsor press releases as well before concluding that trial results are not public. This is part of a wider rule for Level 1–2 (marketed and late-stage) competitors: "Not publicly available" may be written only after checking the canonical source and running at least one search aimed at disproving the claim.